**Optional `lspServers` fields in a Claude Code plugin: `args`, `env`, `initializationOptions`, `settings`, `workspaceFolder`, `diagnostics`**

These fields can be added to a language server config under `lspServers` in a Claude Code plugin, and none is required.

- `args` lists arguments passed to the server.
- `env` sets environment variables for the server process.
- `initializationOptions` holds options sent in the initialize request.
- `settings` holds settings sent by `workspace/didChangeConfiguration`.
- `workspaceFolder` gives the workspace folder path for the server.
- `diagnostics` controls whether diagnostics are pushed into context after edits, and defaults to `true`.

```json
"go": {
  "command": "gopls",
  "args": ["serve"],
  "extensionToLanguage": { ".go": "go" },
  "diagnostics": false
}
```